**Uh oh. Nobody has clicked Connect yet and there's already a `status` of `401` in the proxy log. Did I break something on our Claude Enterprise MCP tunnel (Docker Compose)?**

That line doesn't point to a fault. In the log of `mcp-proxy`, the tunnel stack's proxy, `status` is your MCP server's response, and `401` is normal before the member signs in to the connector. MCP servers behind a tunnel must require OAuth.

Carry on with the test: the member clicks **Connect** on the connector in claude.ai, signs in, and asks Claude to use one of its tools. The `request completed` line for that tool call should show `200` or `202`. If the call itself gets another status, or no line, find where the request failed.